**How report-builder handles missing data**

The report-builder skill in Anthropic's small-business plugin tells Claude never to omit a metric silently, since a missing row reads as a data problem the owner will go hunting for. The metric stays in the summary, marked "n/a" with the reason:

```
**Labor** — n/a (QuickBooks payroll accounts unavailable this run)
```

Every unavailable data source is then repeated once, at the bottom:

```
Not available this run: QuickBooks payroll accounts, Square (auth expired).
Everything else pulled clean.
```